**Returning nothing found from a read action**

A read action in your browser driver may have no text to report, for example when there is no console output. Return an empty string and Claude reads `(empty)`; return any other string and Claude reads it directly. The beta browser toolset (Python and TypeScript SDKs) applies this to the six members whose return value is a string: `read_page`, `get_page_text`, `find`, `read_console`, `read_network` and `javascript_exec`.